A department head rolling out Claude in Word and PowerPoint wonders whether staff approve each edit individually or let changes go through on an earlier blanket approval. A survey got only a handful of replies.

Office agents record the answer for every tool call. In an organization that routes telemetry to its own OpenTelemetry collector (Claude Enterprise, or a deployment on Amazon Bedrock, Google Vertex AI or a gateway), each call produces an `agent.tool_execution` span whose `tool.accept_decision` attribute states how the permission decision was made:

- `manual`: the user approved this specific action.
- `auto_accept`: the user had previously granted standing approval.
- `deferred`: the action was queued for later review.

Her administrator can count spans by this value to audit approval patterns across the organization, and can add `agent.surface` (`doc` for Word, `slide` for PowerPoint) to compare the applications.